Priya writes a C# service that drafts long market reports with Claude. Some responses stop at a limit before the report is finished, so she built a loop that pastes the partial text into a new request.

Resumption, a beta feature, fits this case. The Anthropic C# SDK added it in 13.25.0 (2026-12-22), together with server timeouts. To continue a response that stopped at a limit, she sends the `resumption-2026-10-08` beta and enables `resumption`. A separate setting, `server_timeout_minutes`, sets how long the server works on a request.

The same release added the helper `BetaAutoResumeHandler`, which resumes turns that stop early, and it let threads resume a turn from its token. One caution applies to the upgrade: in the beta types `stop_details` became a union, so her code has to check its type before reading a refusal's fields.